**Q: What value goes in `tool_use_id`? I've been putting the tool's name there. Also, which role carries a tool result back to Claude?**

Use the `id` of the `tool_use` block, the content block in which Claude requested the tool, rather than its `name`. The result travels in a `user` message. For a client-side tool on the Claude API, your application appends two messages in order: Claude's own response as an assistant turn, and then a user turn containing a `tool_result` block. In Python, where `result` is your function's output:

```python
tool_use = response.content[-1]

messages.append({"role": "assistant", "content": response.content})
messages.append(
    {
        "role": "user",
        "content": [
            {
                "type": "tool_result",
                "tool_use_id": tool_use.id,
                "content": f"{result}",
            }
        ],
    }
)
```

The f-string passes the result as a string.